# Reference by Object: Paired Tool Names in the Voluum Plugin for Claude

Voluum is a platform for performance-marketing tracking and analytics. Its listing in the Claude marketplace (claude.com/marketplace/plugins/voluum) presents a plugin for managing and analyzing Voluum ad-tracking campaigns without leaving Claude. Among the tools it lists, which are the named actions the plugin gives Claude, two groups of six cover exactly the same kinds of Voluum objects. One group follows the naming pattern `any_..._created`, and the other begins with `archive_`.

**Affiliate networks** are named in `any_affiliate_network_created` and `archive_affiliate_networks`.

**Campaigns** have the pair `any_campaign_created` and `archive_campaigns`.

**Flows** appear as `any_flow_created` and `archive_flows`.

**Landers** are covered by `any_lander_created` and `archive_landers`.

**Offers** show up in `any_offer_created` and `archive_offers`.

**Traffic sources** complete the set with `any_traffic_source_created` and `archive_traffic_sources`.

A simple rule produces all twelve names. In the `any_..._created` group the object is written in the singular between `any_` and `_created`, whereas in the archive group it is written in the plural after `archive_`. Two-word objects, namely affiliate networks and traffic sources, join their words with an underscore in both groups.

One further tool, `clear_integration_mappings`, falls outside this pairing. It refers to integration mappings, which are not among the six object types above, and it begins with `clear_`.